**Allowing specific plugin marketplaces in Claude Code**

An administrator can permit a local marketplace by listing a `file` or `directory` source with its path, or a hosted `marketplace.json` by listing a `url` source with its URL. Repositories are compared on more fields: URL, `ref`, and `path` for a `git` source, and `repo`, `ref`, and `path` for a `github` source, where `owner/*` is an accepted `repo` value. That wildcard is rejected by `claude plugin marketplace add` and makes the clone fail in `extraKnownMarketplaces`. The allowlist that holds these entries is `strictKnownMarketplaces`.